**I assumed Claude Fable 5.1 could read anything from Claude Sonnet 5.5, being the bigger model. What's the real compatibility list?**

Claude Fable 5.1 isn't on it. The only other models that read Claude Sonnet 5.5's thinking blocks are Claude Opus 5.5, Claude Fable 5.2, Claude Mythos 5.2, Claude Opus 5.6 and Claude Sonnet 5.6. Any other target drops them for that request as `model_binding_mismatch` while still returning 200. That includes a server-side fallback to Claude Sonnet 5.

In the opposite direction, Claude Sonnet 5.5 keeps the reasoning of Claude Sonnet 5, Claude Opus 4.8, Claude Haiku 4.5 and earlier models, plus Claude Haiku 5.5. So Claude Sonnet 5 to Claude Sonnet 5.5 preserves thinking, while the reverse move loses it for that call. The rules are the same on every platform that offers both models.